# Division of labor in the Multi-Agent Research System

The Multi-Agent Research System, the Python `research-agent` demo in `anthropics/claude-agent-sdk-demos`, splits one research request among four kinds of agents. A coordinating Lead Agent directs three types of subagents, which are agents that it spawns to carry out a specific stage of the work. Each role has its own list of tools.

The Lead Agent has a single tool, `Task`. It coordinates the research and delegates. On receiving a request, it divides the subject into 2-4 subtopics.

Researchers come next, and they are spawned in parallel. Each one holds `WebSearch` and `Write`, gathers information from the web and stores what it finds as Markdown files in `files/research_notes/`.

After the Researchers, the Lead Agent spawns the Data Analyst, equipped with `Glob`, `Read`, `Bash` and `Write`. This subagent extracts metrics and generates charts. Its PNG visualizations land in `files/charts/`, while its data summaries go to `files/data/`.

The last subagent spawned is the Report Writer. With `Skill`, `Write`, `Glob`, `Read` and `Bash`, it creates the final PDF with embedded visuals in `files/reports/`.

| Agent | Tools | Output folder |
|---|---|---|
| Researcher | `WebSearch`, `Write` | `files/research_notes/` |
| Data Analyst | `Glob`, `Read`, `Bash`, `Write` | `files/charts/`, `files/data/` |
| Report Writer | `Skill`, `Write`, `Glob`, `Read`, `Bash` | `files/reports/` |

Reading the tool lists side by side shows that `WebSearch` belongs only to the Researcher, `Skill` only to the Report Writer and `Task` only to the Lead Agent.